**Q: My understanding is that the integration-management workplan puts the Required Consents deadline in its Day 90 phase. Right? What else lands there?**

Right. The integration-management skill, part of the corporate-legal plugin in Anthropic's claude-for-legal repository, makes it a critical Day 90 item owned by legal: all Required Consents must be obtained or escalated, and the deadline comes from `pa_dates.required_consents_deadline`. The phase's other critical item is resolving Tier 3 contracts, those with change of control provisions.

Three high-priority items complete legal's Day 90 list. They are the entity rationalization decision, where the recommendation is to keep separate, merge or dissolve; documentation of benefits plan assumption or termination; and a secondary push on the consents still outstanding.